An agent querying a data warehouse may find that a table is missing, that access is denied, that the docs are outdated, or that a field holds an unknown enum value, meaning a coded value it does not recognize. Anthropic's warehouse analytics skill template, a fill-in outline of agent instructions published on June 3, 2026, reserves a spot for saying what the agent should do in these four cases. That spot is a bracketed placeholder rather than finished guidance. It appears in the template's Troubleshooting Guide under the heading "When Information Is Missing".